**Q: Remote MCP server in Claude Desktop, Entra ID sign-in fails with AADSTS9010010. Fix?**

That Microsoft Entra ID error means the identity provider rejects the OAuth `resource` parameter. Claude Desktop v4.29.0 (2026-10-27) added `omitResource` for this case. Set `"omitResource": true` in the `oauth` settings of the remote `managedMcpServers` entry. It also suits any other identity provider that rejects `resource`.

The option has three requirements:

- The entry has its client ID.
- The entry has a scope that names the API.
- The entry has exactly one sign-in server: a tenant ID, one authorization server, or an authorization URL and token URL.

If any of these is not met, Claude Desktop does not load the server, so confirm all three before you deploy the change.